**Q: So my Zoom Video SDK app finally builds on Windows, which felt like a win, and then the moment I launch it I get "DLL not found". What did I miss, and can I stop it from happening on every build?**

The SDK's DLLs aren't in the directory that holds your executable. The Video SDK Windows troubleshooting guide in the partner-built Zoom plugin (`anthropics/knowledge-work-plugins`) lists this as a runtime issue and fixes it by copying all DLLs from `SDK\bin\` to your output directory. To automate the copy, add this command as a Post-Build Event:

```cmd
xcopy /Y /D "$(SolutionDir)SDK\bin\*.*" "$(OutDir)"
```

It copies the contents of `SDK\bin\` under the solution directory into `$(OutDir)`.